A 400 reading `model must be one of: ...` after picking a model in the road trip planner means the request named a model the app has not listed. This Claude Managed Agents quickstart from Anthropic keeps a single list that the picker and the server-side check share, so the fix is one edit: add the missing model to the list in `src/lib/models.ts`.